**The Microsoft 365 card in Claude for Government**

The **Microsoft 365** card controls the built-in Microsoft 365 connector in Claude for Government. The connector is read-only unless an administrator selects write permissions under **Access** on that card. Control over individual tools is limited: apart from **Optional tools**, the card has no per-tool setting.